Dmitri dispatches delivery vans and uses a Claude Code plugin command that fetches data from an outside service. Sometimes the connection drops or the service refuses because of too many requests, and he wants the command to respond sensibly.

The tool-usage reference in the plugin-dev toolkit's mcp-integration skill gives an error handling pattern for failed calls to MCP (Model Context Protocol) tools:

```markdown
Steps:
1. Try to call mcp__plugin_api_server__get_data
2. If error (rate limit, network, etc.):
   - Wait and retry (max 3 attempts)
   - If still failing, inform user
   - Suggest checking configuration
3. On success, process data
```

After a rate limit, network or similar error, the command waits and retries, up to a maximum of 3 attempts. If the call is still failing, it informs the user and suggests checking the configuration. On success it goes on to process the data. Dmitri writes these steps into the command with his own tool's full name.